Verbatim quotes, pin cites and notes for an element chart are kept in their own CSV file, named `[chart-slug]_sources.csv`, while the chart's values go in `[chart-slug].csv`. The pair is produced for every chart, in patent mode and in civil mode alike. Writing both files is a standing output requirement of the `/claim-chart` skill in the claude-for-legal repository published by Anthropic.